No errors appear in the logs of Luca's wine-pairing assistant on Claude Haiku 4.5, yet some replies come back with no reasoning. It happens after his code trims the last assistant turn down to its tool call, and when he starts the reply with "Pairing:" himself.

Both cases switch off extended thinking (thinking type `"enabled"` with `budget_tokens`, deprecated). The final assistant turn of a request has to start with a thinking block. If it doesn't, the Claude API serves the request with thinking off. A prefilled response, where the developer writes the reply's first words, is also served with thinking off on models that accept prefill, because Claude thinks at the start of each assistant turn that isn't prefilled.

Luca keeps the thinking block first in that final turn and drops the prefill wherever he wants reasoning.